**Does the version number in my plugin manifest matter after listing?**

*I put a `version` in `plugin.json` when I first submitted to the Claude directory and haven't touched it since. I figured it was cosmetic, since the directory sees my commits anyway.*

It does real work. Installed copies of your plugin use the `version` value in `plugin.json` to tell that an update exists. The Claude directory does pick up new commits on the branch or tag it tracks, but that is a separate matter from how installed copies detect a newer release. So if your plugin sets `version`, raise it with each release you push. This advice applies only when the field is set in `plugin.json`, as it is in your case.